**`ClaudeSDKClient` or `query()`: which one does the Cookbook's vulnerability agent use?**

Both, for different stages. The April 2026 Claude Cookbook vulnerability detection pipeline, written with the Python Claude Agent SDK, starts with a threat model, and that stage is a multi-turn `ClaudeSDKClient` session. One turn drafts the model from the code, a second refines it with the application owner's answers, and the session writes the result to `THREAT_MODEL.md`. It is a single session so that the second turn can see the first turn's tool results. The remaining stages, find, triage and report, are chained as separate `query()` calls that emit JSON conforming to a schema.